**I ran each eval case several times. How will the hillclimb report summarize those repeats in a cell?**

That depends on the metric's type. Each repeat is called a rep. For a binary (pass/fail) metric with `reps > 1`, the cell in `report.html` shows the rep-level pass rate: a percentage followed by passes over reps. A case that passed two of its three reps reads `67% (2/3)`. A float metric appears as `mean ± sd` instead, the average with its standard deviation. A report that grades on both kinds of metric will therefore show both formats.